**Background commands outlive a supervisor restart**

*I figured shell commands started by a background session would die when Claude Code restarts that session's process, but mine kept going. Is that a bug?*

It is the default. When the supervisor stops, restarts, or updates a background session's process, the background shell commands that process started carry over to the session's next process.

To have those commands stopped, set `CLAUDE_CODE_DISABLE_BG_EXIT_HANDOFF` to `1`, which requires Claude Code v2.1.196 or later. For example, in `~/.claude/settings.json`:

```json
{
  "env": {
    "CLAUDE_CODE_DISABLE_BG_EXIT_HANDOFF": "1"
  }
}
```

Even with the variable set, sending a session to the background with `←` or `/background` still carries its in-flight background work over.